**My request to Claude has tools but no system prompt of mine at all. So there's nothing system-level to pay for, correct?**

Not quite. Whenever a request uses `tools`, the Claude API automatically includes a special system prompt that enables tool use, and you don't write it yourself. Its length depends on the model and on the `tool_choice` setting: on Claude Opus 5.6 with the default `auto`, for example, it is 285 tokens.

Those tokens are separate from the other tokens that tool use adds, namely the tool definitions, the `tool_use` blocks (Claude's calls) and the `tool_result` blocks (your replies to those calls). To work out the total cost of the request, add the tool use system prompt tokens to your normal input and output tokens.